Marisol prepares returns for clients in a small accounting office, and a retiree has asked her how two states differ on income tax and on what heirs might owe after a death. She wants figures she can trace, not numbers pulled from a blog. AdvisorWorld Reference Data, a plugin listed in the Claude marketplace at claude.com/marketplace/plugins, is built for this kind of lookup. Its listing describes it as a way to look up and compare sourced U.S. state income, estate, and inheritance tax reference data. The data comes with field-level citations, meaning a citation for each individual field, and with verification receipts. Marisol can add it from its marketplace page with the "Add to Claude" button. It supplies reference information and does not give tax or legal advice, so the judgment stays with her.